**Two fields named `CacheControl`: what's the difference?**

*Autocomplete shows `CacheControl` on `TextBlockParam` and again on `MessageNewParams`. I'm new to the Claude Go SDK. Are these duplicates?*

They are two ways to place a prompt cache marker, and they differ in who picks the position. On a block, you pick it. A common spot is the last `System` block, which caches tools and system prompt together:

```go
System: []anthropic.TextBlockParam{{
    Text:         longSystemPrompt,
    CacheControl: anthropic.NewCacheControlEphemeralParam(),
}},
```

The top-level `CacheControl` on `MessageNewParams` leaves the position to automatic placement, which puts the marker on the last cacheable block of the request. Use the block field when a specific position matters to you, and the top-level field when the last cacheable block is where you want it.